A plugin's `agents/` directory in Claude Code is scanned recursively, as project and user subagent directories are, but its subfolders matter in a way theirs don't. A subfolder inside a plugin's `agents/` directory becomes part of the subagent's scoped identifier, the name under which it registers. For example, the file `agents/review/security.md` in a plugin called `my-plugin` registers as `my-plugin:review:security`.